**What automatic cleanup leaves in the Claude Desktop data folder**

Cowork's memory, its plugins, and the disk images of its shell-command virtual machine all survive the automatic cleanup that Claude Desktop performs under the HIPAA configuration. An administrator removing Cowork (local mode) data from a computer has to account for them separately. Memory, plugins, and other data carried between tasks sit in `local-agent-mode-sessions`, alongside the task folders. The disk images are in `vm_bundles`. Both folders are inside the Claude Desktop data folder.